**Briefing: presentation rules in the tres-cost-basis skill**

The tres-cost-basis skill, shipped in the TRES Finance plugin for Claude Code, sets conventions for how Claude displays cost basis figures and the problems found while computing them.

**The costed-assets table.** Assets with cost basis data are shown under the columns Asset, Wallet, Holdings, Cost Basis ($) and Realized P&L ($). The sort key is absolute realized P&L, descending. Gains get green/+ and losses get red/-.

**Number formats.** Fiat values of $1M or more are written "$X.XXXM", values of $1K or more "$X.XXK", and smaller values "$X.XX". Positive gains take a "+" prefix and negative ones a "-" prefix.

**The issues summary.** TRES Finance records problems detected during calculation, such as negative balances, missing fiat values and circular transfers, as financial issues. The GraphQL query `financialIssue`, with the arguments `limit`, `offset` and `severity`, returns `totalCount` and results carrying `type`, `severity`, `message`, `balanceImpact`, `assetClass`, `internalAccount`, `tx` and `subTx`, among other fields. Claude is told to group them by severity and lead with HIGH. LOW issues are reduced to a count, since the most common pattern pairs a handful of HIGH `missing_fiat` issues with many LOW `result_was_rounded` issues, which reflect minor rounding during calculation.

**Transfer-related types.** The type `ignored` marks a skipped sub-transaction, such as an internal transfer to the same account. An internal transfer without a matching counterpart is reported as `no_opposite_tx`, and `circular_internal_sbxs` signals a circular dependency in internal transfer matching.

**The deliverable.** The skill recommends an HTML dashboard file with styled tables for assets with and without cost basis, plus the financial issues summary. It goes in the outputs folder, and the user receives the link.